**`CLAUDE_CODE_AUTO_COMPACT_WINDOW` in a Claude apps gateway policy**

`CLAUDE_CODE_AUTO_COMPACT_WINDOW` sets Claude Code's auto-compact window. Given the value `"200000"` in a managed policy's `env` block, it makes terminal sessions signed in to the Claude apps gateway compact at the 200K boundary:

```yaml
managed:
  policies:
    - match: {}
      cli:
        env:
          CLAUDE_CODE_AUTO_COMPACT_WINDOW: "200000"
```

Claude Code applies the variable without showing the security approval dialog. It covers every model, including those whose IDs end in `[1m]`.